Refusing a tool call in Claude Managed Agents is something a Go client says out loud, not something it signals by skipping the reply. Each `ask` (a tool call paused for the client's decision) gets one answer through `client.Beta.Sessions.Events.Send` in the Anthropic Go SDK's beta namespace, whether that answer is yes or no. A refusal is the same `OfUserToolConfirmation` event as an approval, carrying the deny constant in `Result`.

```go
denial := anthropic.BetaManagedAgentsEventParamsUnion{
    OfUserToolConfirmation: &anthropic.BetaManagedAgentsUserToolConfirmationEventParams{
        ToolUseID: current.ID, // the paused event
        Result:    anthropic.BetaManagedAgentsUserToolConfirmationEventParamsResultDeny,
    },
}
_, err := client.Beta.Sessions.Events.Send(ctx, session.ID, anthropic.BetaSessionEventSendParams{
    Events: []anthropic.BetaManagedAgentsEventParamsUnion{denial},
})
```